An engineer maintaining a podcast platform keeps a configuration file of Claude models that the episode-tagging job may run on. The job needs replies in a fixed data shape. She has been asked to add the Fable and Mythos families and wants only compatible entries.

Her job relies on structured outputs, a stable Claude Platform feature in which Claude's response follows a JSON schema sent with the request. In the Fable family, support covers `claude-fable-5-2`, `claude-fable-5-1` and `claude-fable-5`. The Mythos family has four supported models: `claude-mythos-5-2`, `claude-mythos-5-1`, `claude-mythos-5` and `claude-mythos-preview`.

All seven IDs qualify for her file. With the Python SDK, the job passes the chosen ID as `model` to `client.messages.parse()`, supplies a Pydantic class of tag fields as `output_format`, and collects the parsed tags from `response.parsed_output`.